**Does a queued dream in Claude Managed Agents have to start running before I can abort it? And is there some "canceling" phase to wait through?**

Neither. A dream (research preview) is the asynchronous job that reorganizes a memory store, and you can cancel it whether it's `pending` or `running`. In the Python SDK:

```python
client.beta.dreams.cancel(dream.id)
```

The status becomes `canceled` immediately. Sending the call again to a `canceled` dream is an idempotent no-op, though a `completed` or `failed` dream answers with 400.

What can lag is the token accounting. In-flight work needs a moment to wind down, so the `usage` fields might keep changing for a few seconds. If you need the final count, keep retrieving the dream until those numbers stop moving.